**`as_query_engine()` on the summary and vector indices**

`as_query_engine()` turns a LlamaIndex index into a query engine. The Claude Cookbook RouterQueryEngine notebook (March 1, 2024), a Python example using Claude, calls it differently on its two indices. The summary index gets `response_mode="tree_summarize"` and `use_async=True`. The vector index is called with no arguments. In the code, `documents` holds the loaded text.

```python
from llama_index.core import SummaryIndex, VectorStoreIndex

summary_index = SummaryIndex.from_documents(documents)
vector_index = VectorStoreIndex.from_documents(documents)

summary_query_engine = summary_index.as_query_engine(
    response_mode="tree_summarize",
    use_async=True,
)
vector_query_engine = vector_index.as_query_engine()
```